**Add certificate (Claude Enterprise MCP tunnels)**

**Add certificate** is the control on an MCP tunnel's page in claude.ai that adds your certificate authority (CA) to the tunnel. An Owner or Primary Owner uses it. They reach the tunnel's page from **Organization settings > Tunnels** (https://claude.ai/admin-settings/tunnels) and add the `ca.crt` file there. If you run the CA and aren't an Owner, send `ca.crt` to one. The CA key stays secret.